An IT administrator at a nonprofit has been asked how many meetings were held this year, how many minutes they took, and what a typical month looks like. For the Zoom Meeting SDK, the partner-built Zoom plugin in anthropics/knowledge-work-plugins answers with `getMeetingSDKYTDUsage()`, part of its "Minutes Calculation for Billing" guide. It works through Zoom's Reports API, calling `getDailyUsageSummary(year, month)`, which reads `https://api.zoom.us/v2/report/daily`, for each month from January to the current one in parallel with `Promise.all`. The monthly results are then added together:

```javascript
const ytdTotals = monthlyResults.reduce((acc, month) => {
  acc.totalMeetings += month.totalMeetings;
  acc.totalMinutes += month.totalMinutes;
  acc.totalParticipants += month.totalParticipants;
  return acc;
}, { totalMeetings: 0, totalMinutes: 0, totalParticipants: 0 });
```

Alongside these year-to-date totals, the function returns `monthlyBreakdown` (period, meetings, minutes, participants) and `averageMonthly`, in which each total is divided by the current month number and rounded.